The maintainer of an open-source library notices that a scan never looked at the folder of third-party code bundled in his repository, and he asks whether the scan failed there. The Coverage section of `CLAUDE-SECURITY-RESULTS.md`, the report from the Claude Security plugin for Claude Code, answers this. It states what was examined and what was not, and it names every area deliberately skipped. Each entry of `coverage.skippedComponents` carries the paths left out and a one-line reason, such as vendored, generated or documentation code. The plugin's report spec says a directory skipped on purpose "is disclosure, not failure," so the reason is stated and the area does not silently vanish. According to the spec, Coverage makes the rest of the report trustworthy, since "a reader who knows what you did not look at can calibrate everything else."